Windsor.ai for YouTube & Video, the YouTube analytics plugin made by Windsor.ai, carries the developer tier "Verified" on its Claude marketplace listing. The listing defines the label in these words: "Verified plugins come from developers whose identity Anthropic has verified." The tier therefore refers to Anthropic's verification of who the developer is.